A network operations analyst wants to watch how well the company's Zoom calls are performing, and her current tool keeps querying Zoom's reports over and over. The Zoom plugin's rate-limits reference (in Anthropic's knowledge-work-plugins repository) says that Quality of Service data should come from QSS instead of polling. QSS is push-based: it streams telemetry via webhooks or WebSocket and pushes data 4-6 times per minute. Because the data arrives on its own, it reduces the need for Reports API polling.

For the analyst, this means moving quality monitoring from repeated requests to a receiver for the QSS stream. Using QSS for quality data is the fourth of the reference's five best practices for staying within Zoom API rate limits. Zoom's QSS docs are at https://developers.zoom.us/docs/api/rest/qss-api/.